**Q: I keep seeing the name Runlayer in the Claude Marketplace. What is it, exactly?**

Runlayer is an AI security and enablement platform for enterprises. It is powered by Claude, and its listing appears in the agents and products section of the Claude Marketplace under the heading "AI Security and Enablement Platform." Its stated purpose is to let an organization discover, secure and manage AI clients across the enterprise. The listing groups what it offers into five areas: Runlayer Agents for building agents, Skills and Connectors for approved access to business systems, Shadow AI Discovery for finding unsanctioned AI use, an MCP & LLM gateway for routing traffic, and Runtime Security for guarding against rogue agent actions.